**Scope of `memoryStores.update`**

`memoryStores.update` reaches further than the store's own update route. In Claude Models on Google Cloud (Anthropic managed), this IAM permission authorizes all of the following:

```
POST   /v1/memory_stores/{memory_store_id}
POST   /v1/memory_stores/{memory_store_id}/memories
POST   /v1/memory_stores/{memory_store_id}/memories/{memory_id}
DELETE /v1/memory_stores/{memory_store_id}/memories/{memory_id}
POST   /v1/memory_stores/{memory_store_id}/memory_versions/{memory_version_id}/redact
```

A holder can update the store, create, change or delete a memory, and redact a memory version. The `DELETE` route for one memory falls here, whereas `memoryStores.delete` applies to removing the entire store. Admin and User include the permission; Viewer does not.